Errors from an outdated code set arise when ICD-10-CM codes are recalled without being verified. For that reason, memory is ruled out as a fallback when the lookup tools cannot be reached. If the ICD-10 Codes connector's tools are unavailable, Claude is instructed to halt, give no codes, and let the user know the connector must be installed or enabled. The icd10-cm-skill, which extracts billable diagnosis codes from clinical notes as part of the healthcare plugin in anthropics/healthcare, sets this stopping rule.